Old bugs are scattered through a campground reservation site, and its developer wants to hear about them without finding surprise repairs inside an unrelated change. Her workaround, telling the Claude Fable 5.1 agent to "ignore other bugs," means she never learns what it noticed.

Anthropic's scope prompt for Claude Fable 5.1, an instruction that limits a change to what the task requests, handles this by redirecting discoveries into the summary. These are its opening and closing sentences:

```text
If, while working or testing, you find a pre-existing bug, a performance concern, or behavior the task doesn't mention, don't fix, optimize or extend it in this change unless the requested behavior cannot work without it; report it as a follow-up in your summary.

This is about extras only: implement every behavior the task asks for, completely.
```

Suppose the task is a waitlist. A slow map query gets reported and left alone. A date bug that stops the waitlist from working falls under the exception and may be fixed. The waitlist itself must still be built in full.